`chat_cowork_unified_metrics.chat.message_count` is a number returned by List User Activity (`GET /v1/organizations/analytics/users`, Claude Enterprise plan, API key with `read:analytics` scope). It counts chat messages sent while members had Chat and Cowork unified turned on, meaning Cowork's features inside claude.ai chat. A chat can begin counting as a Cowork session, for example when Claude runs code or edits a file in it. Later messages in that chat can then land in `chat_cowork_unified_metrics.sessions.message_count`. For that reason, do not compare this field directly with `chat_metrics.message_count`.